Being cut off does not make a worker's file degenerate in `/math-proof:siege` (math-proof plugin): the judge screens a partial file by the test it uses for a finished one. Having no answer at all does, and is recorded as "DEGENERATE: no answer". Each query k of round r-1 receives a single line, exactly "round{r-1}_q{k}: OK" or "round{r-1}_q{k}: DEGENERATE: one-line reason". These verdicts go into `DIR/judge/screen_r{r-1}.md` in the run directory.